Priya runs operations for a small online shop. Most of her day is spent working in Claude, and she is tired of switching to another window whenever she wants to know whether the site's monitors are healthy or what the status page says. Her company uses Checkly for this, so she looks for an official way to connect the two.

The Claude marketplace lists a plugin named "Checkly" at claude.com/marketplace/plugins/checkly-mcp. It is Checkly MCP, which the listing identifies as Checkly's official MCP server. The listing summarizes its purpose in one line: "Access and manage your monitors, tests, alerts, and status pages." Those four areas cover what Priya checks during the day. To set it up, she uses the listing's "Add to Claude" link.